**Questions about removing a domain entry from a Claude Tag Bundle**

These answers apply to the beta Claude Tag API (header `experimental-claude-tag-2026-10-21`), which only Claude Enterprise organizations can use. A domain entry is a rule in a Bundle that allows or blocks Claude's requests to the hosts it names.

**Which identifiers does the call take?**
Two: the entry's `apr_` ID and the `capp_` ID of the Bundle that holds it. In the Python SDK:

```python
import anthropic

client = anthropic.Anthropic()

deleted = client.beta.organization.claude_tag.bundles.domains.delete(
    "apr_01Tk7mWb4XcQ9dF2yLs8Vn3e",
    bundle_id="capp_011CZkZjLP1cWxj5EtMmdgbq",
)

print(deleted.bundle_domain_id)
```

**How do I know that it worked?**
The API answers with a short confirmation that repeats the removed ID:

```json
{
  "type": "bundle_domain_deleted",
  "bundle_domain_id": "apr_01Tk7mWb4XcQ9dF2yLs8Vn3e"
}
```

**If I remove an allow entry, does Claude lose the host?**
Not necessarily. Once the entry is gone, the other entries, the credentials, and the environment (the sandbox that Claude works in) decide. An allow entry limited to some methods or paths also causes unmatched requests to its host to be refused, and the environment might permit those requests after the entry disappears. Removing an allow entry can therefore give Claude more access.

**And a block entry?**
The same warning holds. The environment might allow what the block was refusing.

**Can the API remove entries from any Bundle?**
No. Certain Bundles can be edited only in claude.ai, among them the Bundle that an on-call setup attaches. Individual entries can also be read-only, and the API can neither update nor delete those.